**Prompt caching affects input processing only**

Prompt caching in the Claude API stores prompt context for reuse, and its speed effect is limited to input processing time. The time spent generating the response does not change. For that reason, a timing test of caching should request a short output, which keeps generation time low. The Claude Cookbook tutorial of August 14, 2024 did so with the question "What is the title of this book? Only output the title."